**Changing the subject should get a conversation moving again after Claude declines something, right? My user asked a totally unrelated follow-up and `claude-opus-5-5` refused that as well.**

A new topic doesn't clear it. While a Claude API conversation still holds the declined turn, the same model, `claude-opus-5-5` in your case, keeps returning refusals for the later turns. The cause is the earlier turn that's still in the history.

You have three ways to recover. Remove the declined turn from the conversation, rephrase it, or, if you retried the request on another model and got an answer, continue the conversation on that model. Message threads are handled differently: there you start another thread.